A product manager at a logistics startup needs a getting-started page for a new tracking feature. The company's only technical writer is busy, and the manager's own drafts never sound like the rest of the site.

Docs drafting in Mintlify fits this task. Mintlify is a Claude-powered documentation platform, and its Claude Marketplace listing describes the process: a user describes what they need, the Mintlify agent writes or edits pages in the team's style, and the agent then opens a pull request for review. A pull request is a proposed change that someone can look over before accepting it. The manager would describe the page to the agent, and the writer could review the resulting pull request. Since the agent edits pages as well as writing them, the same route works when an existing guide needs revision.